**Q: If I switch on 30-day retention to fix the 400s my App Attest app gets from Claude Opus 5.6, does it affect only the app? Our organization is on Legacy ZDR.**

No, it reaches further. The setting applies to the app's workspace and also covers that workspace's Developer API key requests.

The errors come from the retention rule. Covered Models, such as Claude Opus 5.6 and Claude Fable 5.2, require 30-day data retention. In an organization with legacy zero data retention (Legacy ZDR), requests to them from an iOS or macOS app using App Attest return a 400 error, even where Developer API keys can call the same models with Legacy ZDR. Enabling 30-day retention for the app's workspace lets the app's requests through.